**"Token limit reached" and the 75% warning in Claude Desktop**

A message reading "Token limit reached" that can't be closed means a person in a third-party Claude Desktop deployment has hit the token limit. Two settings define that limit: `inferenceMaxTokensPerWindow` and `inferenceTokenWindowHours`. Before that point, Chat, Cowork and Code show a warning at 75% of the limit, a feature that v4.29.0 added on 2026-10-27. Administrators who want the warning earlier or later set `inferenceTokenWarningPercent` to a number from 1 to 100.